A programming instructor is writing a small client for her class. It already shows the templates that a Model Context Protocol (MCP) server offers, and now she wants a student to pick the code review one, paste in a function and get the template back with that function filled in.

The request for this is `prompts/get`, which retrieves one specific MCP prompt. Its `params` hold the prompt's `name` and an `arguments` object:

```json
{
  "jsonrpc": "2.0",
  "id": 2,
  "method": "prompts/get",
  "params": {
    "name": "code_review",
    "arguments": {
      "code": "def hello():\n    print('world')"
    }
  }
}
```

The request metadata `_meta` is left out here for brevity, but in specification version 2026-07-28 every request MUST include the required `_meta` fields. If she wants suggestions as students fill in values, prompt arguments may be auto-completed through the MCP completion API.